**Setup scripts for Claude Code cloud environments**

A setup script is a script that runs before each new cloud session. It can be added in Claude Code cloud sessions and in Claude Desktop. Its uses are installing dependencies, configuring settings and setting environment variables. One exception applies: the script is skipped on resume, so it does not run again when an existing session is picked back up.